# Decision guide: which Anthropic PHP SDK version does your administration tool need?

An administration tool written in PHP should pin `anthropic-sdk-php` at or above the release that introduced each capability it calls. Find the newest row you depend on and treat that version as the floor.

| The tool needs | Added in | Date |
|---|---|---|
| Claude Code managed settings in the Admin API | 1.11.0 | 2026-11-19 |
| The `sandbox_egress_restricted` error on Admin API plugin methods | 1.11.0 | 2026-11-19 |
| The `image_dimensions_too_large` error code | 1.12.0 | 2026-11-20 |
| External Storage (Admin API beta) | 1.13.0 | 2026-11-23 |
| Webhook events for external storage failure and recovery | 1.13.0 | 2026-11-23 |
| Google-managed data controls for Google Cloud projects or user profiles | 1.14.0 | 2026-11-24 |
| Compliance review cases, notices and items | 1.14.0 | 2026-11-24 |
| Connectors, Connector Requests and Connector Request Blocks in the Admin API | 1.19.0 | 2026-12-09 |
| Reading and replacing the IP allowlist | 1.19.0 | 2026-12-09 |
| Claude Tag Bundle repository and plugin endpoints | 1.19.0 | 2026-12-09 |

A tool that only handles Claude Code managed settings can start at 1.11.0. Adding External Storage raises the floor to 1.13.0, and that feature arrived as part of the Admin API beta. Release 1.13.0 also added an error code to Message Batches creation, which matters if the same codebase submits batches.

Anything that edits the IP allowlist or works with connectors needs 1.19.0. The allowlist support added there covered two operations, reading the list and replacing it.